Students in Mei's music theory class ace her multiple choice checks by eliminating obviously silly options, then struggle to apply the ideas.

The Knowledge Check Quiz option in Lesson 4 of Claude Academy's AI Fluency for Educators course offers a better build process. It recommends 5-10 questions of varying difficulty that mix multiple choice, short answer and application types, each connected to specific objectives. Mei asks the AI to help write clear question stems and plausible distractors, meaning wrong options that look believable. She also creates detailed explanations of why right answers are right and wrong answers are wrong. The final check remains her job: she must verify that all answers are correct, check for unintended bias or confusion, ensure an appropriate challenge level, and consider how students might misinterpret questions.